`addTool(Class<T>)`, as offered by the beta `MessageCreateParams` builder in the Anthropic Java SDK, validates by default. The SDK derives a JSON schema from the tool class, checks it locally, and throws an `IllegalArgumentException` when it finds something disallowed. Examples of rejected items are `minimum`, a `Map` field, `pattern` and `default`. This check resembles the subset of JSON Schema that the Claude API supports without matching it exactly.

```java
// GetWeather is a tool class; its derived schema is checked here.
MessageCreateParams.builder().addTool(GetWeather.class);
```